`sessionId` in Java, `sessionID` in PHP and `SessionID` in C# and Go are the SDK spellings of the `session_id` field on a Claude Managed Agents dream. Once the dream is `running`, the field points at the session that executes its pipeline. Streaming that session's events shows in real time what the dream is reading and writing. When the dream reaches a terminal state, the session is archived and not deleted, so its transcript stays available. Dreams are research-preview jobs on the Claude API that reorganize a memory store using past session transcripts.